Before a planning workshop, a head of design needs to know how much time to set aside: how long does setup take, and how quickly can her team produce on-brand screens afterward? For Bolt, the StackBlitz app-building tool, Anthropic's case study gives two figures. First comes the autonomous research phase of the design system agent, which consolidates a company's design sources. It runs from 40 minutes to an hour and a half depending on how many sources are connected, and averages around 53 minutes. That generation happens once. From then on, any team member can prompt Bolt for unlimited on-brand prototypes in roughly five minutes each, and the case study says they need minimal engineer rework to ship.